**Q: A teammate told me the appeal of Zoom's S2S OAuth is that you skip redirect URIs entirely and one token covers the whole account. Is that accurate?**

It is. The OAuth flows guide in the Zoom plugin, a partner-built Claude plugin in the anthropics/knowledge-work-plugins repository, lists three advantages of Server-to-Server (S2S) OAuth. It is simple, with no redirect URIs and no user interaction. It is secure, because the credentials are stored server-side only. It is account-wide, since a single token serves all account operations.

The guide attaches one caveat your teammate left out: S2S OAuth provides no refresh token, so the app requests a new token when the current one expires.